Going from an empty Ruby file to a reply from Claude Opus 5.6 involves four steps: install the gem, require it, create a client, and send a message. The model ID is written as a Symbol, and because it contains hyphens it takes the quoted form `:"claude-opus-5-6"`. Each message is a `{ role:, content: }` hash inside an array. The method that carries all of this to the Claude API is `client.messages.create`.

```bash
gem install anthropic
```

```ruby
require "anthropic"

client = Anthropic::Client.new
message = client.messages.create(
  model: :"claude-opus-5-6",
  max_tokens: 16000,
  messages: [{ role: "user", content: "Name three Ruby web frameworks." }]
)
```